**Q: I'm pulling organization-wide summaries for a date range from Claude's Analytics API. What type represents each day in what comes back?**

Each day is an `AnalyticsSingleDayActivitySummary` object. In the Claude organization Analytics API, that object is the per-day entry in the `/summaries` response. The endpoint, called Get Activity Summaries, returns organization-wide activity summaries for a date range:

```
GET /v1/organizations/analytics/summaries
```

The request covers a range of dates, and as its name indicates, each `AnalyticsSingleDayActivitySummary` entry in the response summarizes the activity of a single day.